**A mentioned file turns into a one-line notice**

After reorganizing her research scripts, Ingrid `@`-mentions a config file in Claude Code. In place of its contents she gets:

```text
Referenced <path> (not read: could not be examined)
```

The line means Claude Code couldn't work out where the path leads. One cause is symlinks that form a loop, which is easy to create while moving folders around.

Claude is told to read the path with its file tools instead. That second attempt can succeed when Claude Code only ran out of time to examine the path, so Ingrid may not have to do anything. When the path's symlinks don't resolve, however, that read is refused too.

In that case she has two fixes. She can repair the link on disk, or she can `@`-mention the file by a path that resolves, such as the config file's real location.